**What does `clear_thinking_20251015` actually do? I saw it in a teammate's config.**

It is one of the server-side strategies of context editing, a beta Claude API feature enabled with the `context-management-2025-06-27` header. The strategy manages `thinking` blocks from earlier assistant turns and lets you decide how much of that thinking is preserved. You can keep more thinking blocks to maintain reasoning continuity across turns, or clear them more aggressively to save context space. The `keep` parameter controls the choice. Prompt caching is part of the trade-off: kept thinking blocks preserve the cache, while clearing invalidates the cache at the point where the clearing occurs.